The Anthropic webinar "Scaling Claude with Cost Controls" teaches three commitments for keeping consumption pricing on Claude Enterprise predictable with one admin and no finops (financial operations) function. Anthropic lists this topic under the phrase "Spend without surprises." The webinar also covers the newest features, meaning what had just shipped for cost management and what was coming next, "straight from the product team."